Keeping one model, one set of tool definitions and the same request settings from the first turn of a conversation to the last is a latency practice on the Claude API. Consider a travel planner that adds a tool on turn five: that change between calls can throw away the benefit of the stored prefix. Edits to `system` or `tools` are better made between conversations. What the steady configuration protects is the prompt cache, which can restart when any of these elements changes.